**Q: I assume rolling out `fastModePerSessionOptIn` wipes everyone's fast mode choice in Claude Code. If we undo it later, does each person start from scratch?**

Nothing gets wiped. Setting `fastModePerSessionOptIn` to `true` makes every Claude Code session start with fast mode off, so users have to run `/fast` each time, but each user's fast mode preference is still saved underneath.

Remove the setting and the default persistent behavior comes back. On the Anthropic API, that default means fast mode a user turned on in an interactive session carries across sessions on a supported model. Fable 5.2 is the exception, because fast mode persists on it only if the user turned it on while using Fable 5.2.